**Why eligibility has two halves: a short lesson on end-customer ZDR**

Zero data retention (ZDR) can't be handed to every customer of a product built on Claude Platform. On certain models, the platform first determines which of its customers, termed end customers, are eligible, and those who aren't must be served with standard data retention on those models.

Eligibility combines a relationship and a qualification. The relationship is a direct agreement between the end customer and the platform. The qualification comes in one of two forms: a place on Anthropic's eligibility list, or a match with criteria that Anthropic has approved in writing. Neither half is enough alone. A listed company with no direct agreement doesn't qualify, and neither does a contracted company that is absent from the list and misses the approved criteria. The platform must not begin ZDR service for anyone outside these two groups.

The criteria route leaves a trail. The platform writes down which criteria it applied, on what date, and with what result. Later, when it marks an end customer who passed, it sets the type to `policy`.

Timing follows from the same logic. Since the check decides who may receive ZDR, it has to be finished before the offer is made on a covered model. Anthropic can give a platform a later date for a specific model, and then the steps for that model are due by that date. The later date belongs to that model only. It may not postpone everything either, because the Platform Zero Data Retention terms might have to be accepted before the date arrives.